A banking analyst pulls a long export of past acquisitions, some old, some tiny and some never completed, and has to cut it down. The initiating-coverage skill's valuation reference (equity-research plugin, Anthropic's anthropics/financial-services repository) gives the filters for precedent transactions analysis, which values a company by prices paid for similar companies. He keeps deals in the same or a similar industry, of similar size, meaning within 0.5x to 2x the target's size, and with similar business characteristics. Recent transactions are preferred, from the last 3-5 years. Deals should be announced and closed, so he avoids withdrawn ones. The typical universe is a minimum of 5-10 transactions, focused on recent deals, with the more recent ones weighted higher.